A single IAM role covers a coordinator's session and the subagents working in it, in the Claude Managed Agents beta on Amazon Bedrock. Picture a coordinator session running as role A that delegates to an agent created with role B. The subagent runs as A. The deciding value is the session's role, and the one passed over is the role in the subagent's `execution_identity`, the field that names the IAM role for an agent's own sessions.